The Invoices & Payments for GoHighLevel plugin, from MakeBox, reaches further than its name suggests. According to its Claude marketplace listing, installing it gives access to all MakeBox tools for GoHighLevel, not only those for invoices and payments. The listing puts this at more than 700 actions and names contacts, conversations, calendars, deals, workflows, emails, social posts and AI agents among the areas covered, adding "and more."